`/claude-api latency-optimize` withholds three descriptions from any latency change until the project's eval supports them: free, safe and unable to change answers. The eval is the project's test of answer quality. In this claude-api skill workflow, "adds no cost" refers to dollars and makes no claim about what the Claude API application returns. A project that has no eval still gets output, but its changes are proposals and its timings carry the label "quality not checked".